**Q: New to this API. I have the ID of a Zoom Scribe batch job. Which call shows me its files?**

Send a GET request to the job's `files` path. In the Zoom AI Services API the endpoint is:

```
GET /aiservices/scribe/jobs/{jobId}/files
```

Put the ID of your batch Scribe job in place of `{jobId}`. The operation ID is `listBatchJobFiles`, and its summary is "List Batch Job Files", per the AI Services endpoint inventory in the Zoom plugin, a partner-built Claude plugin in Anthropic's knowledge-work-plugins repository. Note the `/files` suffix: without it, `GET /aiservices/scribe/jobs/{jobId}` is a different operation, `getBatchJobStatus`, which gets the job's status. The API's base URL is `https://api.zoom.us/v2`.